Rafael, a junior analyst at an asset manager, gets three requests about the same stock: line it up against its peers, value it from its cash flows, and summarize the quarter it just reported. He has been typing multi-paragraph instructions into Cowork for each.

With Anthropic's financial services plugins installed in Cowork, each request has its own Skill, a capability he invokes by typing `/` during a session:

```
/comps [company]
/dcf [company]
/earnings [company] [quarter]
```

`/comps` runs a comparable company analysis. `/dcf` builds a DCF (discounted cash flow) valuation model. `/earnings` generates a post-earnings update report and takes a quarter as well as a company. Rafael swaps the bracketed placeholders for real values. All three outputs are AI-generated financial analysis, so a qualified professional should always review them before they are used in decision-making.